Following habits from a team wiki, a developer on a restaurant point-of-sale product arranges help material for Claude as a trail of pages, each leading to a more detailed one. For an Agent Skill, whose entry point is the `SKILL.md` file, that shape is too deep:

```markdown
# SKILL.md
See [advanced.md](advanced.md)...

# advanced.md
See [details.md](details.md)...

# details.md
Here's the actual information...
```

References belong one level deep from `SKILL.md`, because Claude might only partially read a file reached through another referenced file. Every reference file should have its own direct link:

```markdown
# SKILL.md

**Basic usage**: [instructions in SKILL.md]
**Advanced features**: See [advanced.md](advanced.md)
**API reference**: See [reference.md](reference.md)
**Examples**: See [examples.md](examples.md)
```

Direct links ensure that Claude reads complete files when they are needed. For the point-of-sale material, that means any file currently reachable only through `advanced.md` gets listed in `SKILL.md` as well.